An HTTP 400 status from `POST /v1/organizations/rbac_groups/{rbac_group_id}/members` does not by itself say which error occurred, since the beta Add RBAC Group Member endpoint of the Claude API lists two specific codes under that status. A Claude Enterprise organization's client can tell them apart by reading `error.details.error_code` in the response body. The two listed values are `rbac_group_grants_owner_access` and `rbac_group_owner_access_unconfirmed`.